**`request_id`: the value to quote to support**

The `request_id` of a Claude Tag API call is found in the response body. When you contact support about a request that failed, include this value in your message. Error handling that stores it alongside the HTTP status and any `error.details.error_code` keeps it available later. The Claude Tag API is a beta, and access is limited to Claude Enterprise organizations.